An alert-digest daemon for a solar-panel installer is written in Go and used to load default AWS credentials. The platform group has now replaced the team's keys with one token for Amazon Bedrock, and the developer must hand it to the client in code.

The Anthropic Go SDK takes a bearer token, an alternative to AWS credentials, through an `aws.Config`. `bedrock.NewStaticBearerTokenProvider` wraps the token, and `bedrock.WithConfig` applies the configuration:

```go
import (
	"github.com/anthropics/anthropic-sdk-go"
	"github.com/anthropics/anthropic-sdk-go/bedrock"
	"github.com/aws/aws-sdk-go-v2/aws"
)
// ...
	cfg := aws.Config{
		Region:                  "us-west-2",
		BearerAuthTokenProvider: bedrock.NewStaticBearerTokenProvider("your-bearer-token"),
	}
	client := anthropic.NewClient(
		bedrock.WithConfig(cfg),
	)
```

The `aws` package comes from `github.com/aws/aws-sdk-go-v2/aws`. Requests go through `client.Messages.New`, for example with Claude Opus 4.6 as `us.anthropic.claude-opus-4-6-v1`. For models numbered 4.6 or lower, the daemon stays pinned to the last major SDK version before API version `2026-10-21`, which those models don't support on Bedrock.